**Q: An API my Zoom App needs shows up in `unsupportedApis` for one user. Does that mean their Zoom client is out of date?**

Yes. When `unsupportedApis` contains an API your app needs, the user has an old Zoom client and needs to update it, according to the Zoom Apps SDK troubleshooting guide in the Zoom plugin (Anthropic's knowledge-work-plugins repository). The `unsupportedApis` value comes back on the object returned by `config()`.

Missing Collaborate or Layers APIs have a wider set of causes: host privileges or a client/version mismatch. For those, check `unsupportedApis` together with `clientVersion`, make sure the required features are enabled in the Zoom Marketplace, and test as the meeting host where that is required.